**New to tracing here. My Managed Agents trace has spans starting with `anthropic.tool_use` and others with `anthropic.mcp_tool_use`. What's the difference?**

Both are emitted by the Claude API and delivered to your telemetry destination, and the prefix tells you what kind of tool ran. `anthropic.tool_use <name>`, for example `anthropic.tool_use bash`, is a tool from the prebuilt toolset (`agent_toolset_20260401`: bash, file read/write/edit and search tools) that the API ran in the environment, the container where the agent's tools execute. `anthropic.mcp_tool_use <name>` is an MCP tool, and it carries `anthropic.mcp.server.name`, so you can tell which MCP server it belongs to. API tracing is in beta, and span names and attributes can change between versions.